"Which field on the agent do I list these in?" asked Wen, a backend developer with a spreadsheet open to track which version of each team procedure belonged to which agent. Her procedures were skills, each a `SKILL.md` file under `.claude/skills/` in a GitHub repository.

With Claude Managed Agents (beta `managed-agents-2026-04-01`), skills that come from a mounted GitHub repository need no field at all. There is no upload, no `skills` field on the agent and no version bookkeeping, because the skills arrive with the repository and not with the agent definition. Wen leaves the agent unchanged and adds a `github_repository` resource when she creates the session. The skill the agent gets is the one on the branch she checked out. This holds on Anthropic-hosted `anthropic_cloud` environments only, since self-hosted sandboxes don't clone GitHub repositories.